A music school streams lessons through a custom Windows meeting app. Its developer, Ingrid, already handles presenters starting and stopping, but she also wants to log a presenter pausing, switching what they show, or the local teacher sending computer sound.

The Zoom plugin's Windows Meeting SDK guide, in the anthropics/knowledge-work-plugins repository, lists further values in the `SharingStatus` enum, the type passed to a share listener's `onSharingStatus` callback:

```cpp
Sharing_Pause,               // Sharing paused
Sharing_Resume,              // Sharing resumed
Sharing_ContentTypeChange,   // Content type changed
Sharing_SelfStartAudioShare, // Started audio share
Sharing_SelfStopAudioShare   // Stopped audio share
```

`Sharing_Pause` and `Sharing_Resume` cover a paused and resumed share, and `Sharing_ContentTypeChange` signals a changed content type. `Sharing_SelfStartAudioShare` and `Sharing_SelfStopAudioShare` mark the start and stop of an audio share. The guide's sample listener has cases for pause and resume, and prints the last three values through its `default` branch.